**Requests that moved to a different AWS region**

Arjun runs Claude Code through Amazon Bedrock. He sets `ANTHROPIC_SMALL_FAST_MODEL_AWS_REGION` to give the small fast model its own AWS region. For cheap batch work he also picked that same model as his main model, spelling its name differently. After updating, he sees those main-model requests in his main region.

Claude Code 2.1.335 (December 3, 2026) made this change. Bedrock and Mantle requests for a main model that is the small fast model under another spelling began using the main AWS region, and not the region in `ANTHROPIC_SMALL_FAST_MODEL_AWS_REGION`.

For Arjun, the region to look at for these requests is now his main one. If he wants them served elsewhere, editing `ANTHROPIC_SMALL_FAST_MODEL_AWS_REGION` won't move them, because they follow the main AWS region setting.